Referees use a study app that quizzes them on a sport's complete officiating handbook, which sits in the system message and is marked for reuse. On the very first test call, the developer sees a zero where she expected reused tokens and assumes that the setup failed.

A zero there is normal for a first request with prompt caching in the Claude Messages API. When a system message holding a large document is marked with `"cache_control": {"type": "ephemeral"}` and cached for the first time, the `usage` fields read as follows:

- `cache_creation_input_tokens` counts the entire system message, including the document.
- `cache_read_input_tokens` is 0, because there is no cache hit on the first request.
- `input_tokens` counts only the user message.

In the Python SDK, `print(response.usage.model_dump_json())` displays these values.